A documentation lead lets an AI agent draft long setup guides. Programmers down the hall can run tests on their agent's code, but she assumes prose can only be checked by reading every line herself.

Anthropic reports otherwise in its article "Building effective human-agent teams." It found that the best long-running agents have many different ways to verify their work before a human looks at it. Code has tests, but most other work can be verified as well; technical docs, for example, can have rubrics and style guides applied to them. The article's reasoning is that when humans set the bar and ensure all work assigned to an agent can be vetted, quality stays high and does not drift from the original intention. The lead can write a rubric, supply the style guide, and have drafts checked against both before they reach her.